**Choosing the current `onService` callback on iOS**

iOS developers integrating Zoom Contact Center may come across two similar callback names and need to know which one to adopt. The longer form, ending in `description:`, is the preferred one:

```
onService:error:detail:description:
```

Its shorter counterpart, `onService:error:detail:`, has been deprecated. This guidance appears in the versioning and compatibility notes of the Contact Center skill, part of the partner-built Zoom plugin for Claude in the anthropics/knowledge-work-plugins repository.